**My understanding was that the session-level stream in Managed Agents carries everything, so a subagent's partial text should show up there too. Correct?**

Not for live previews. In Claude Managed Agents (beta), previews of text still being generated are scoped to a thread, and a connection previews only the thread it is reading. `GET /v1/sessions/{id}/events/stream` previews the primary thread. A child thread's previews are never cross-posted to it.

To watch a subagent write, open that thread's own stream and opt in there, since it accepts `event_deltas[]` too:

```
GET /v1/sessions/{sid}/threads/{tid}/stream?event_deltas[]=agent.message
```

`GET /v1/sessions/{sid}/threads` lists the session's threads. The thread endpoints are beta-gated, so a request without the managed-agents beta header gets a 404.